**Where brand colors fit in an MCP App for Claude**

A developer who wants company colors in an interface embedded in a Claude conversation can apply them to accents and to elements that carry identity. The structure is treated differently. Backgrounds, text, borders and icons should take their colors from the palette supplied by the Claude client, so the core UI looks native to its surroundings. That supplied palette is the set of host color tokens, and the interface that receives them is called an MCP App.